**We have ZDR for Claude Code and also use CMEK. Artifacts: available or not?**

Partly. With zero data retention (ZDR) for Claude Code, artifacts are available in chat and in Cowork, but they aren't available in Claude Code. The artifacts your users make in chat and Cowork aren't covered by ZDR, so don't assume that setting extends to them. Customer-managed encryption keys (CMEK) add no block of their own, since artifacts are available to organizations that use CMEK. In practice, your users can work with artifacts in chat and Cowork and not in Claude Code.